The first word typed after the command decides which of five actions a user gets when managing matter workspaces in the regulatory-legal plugin from Anthropic's claude-for-legal repository. That word is `new`, `list`, `switch`, `close` or `none`, optionally followed by a slug that names a matter. Claude is instructed to read it as the first token of `$ARGUMENTS` and dispatch on it. For example:

```
/regulatory-legal:matter-workspace switch <slug>
```

The full argument pattern is `<new | list | switch | close | none> [slug]`, and the skill behind the command is `matter-workspace`.